Picking work up again in Claude Managed Agents is subject to rules, and those resume rules belong to the session. An application that tracks its running work will also see status transitions, with idle and terminated among the states that carry specific meanings. Transitions, state semantics and resume rules together make up the session lifecycle, which the Sessions topic of the product's documentation covers.